**Q: Half our fleet is still on an older Claude Desktop. Surely old versions just skip a profile key they don't recognize, so I can push `codeSessionRetentionIncludeSshAndWsl` today?**

Don't count on that with a device profile. Update all devices first, and only then put the key in the profile. `codeSessionRetentionIncludeSshAndWsl`, which deletes idle SSH and WSL Code sessions, was added in Claude Desktop v18.19841.1 (2026-12-01), and older versions can react badly to it.

On Linux, older versions can refuse a profile that holds a key they do not know. On Windows, older versions refuse a profile that holds only such keys. When that happens, the settings made in Setup stop applying as well, so the damage goes beyond the one key.